**Q: What labels can appear in the "Gap" field of a vendor-agreement-review finding?**

There are five: Missing term, Weaker than standard, Weaker than fallback, Non-standard structure and Unacceptable. The `vendor-agreement-review` skill in Anthropic's commercial-legal plugin has Claude assign one of them to each place where a vendor contract deviates from the team's playbook, the file recording its standard positions and accepted fallbacks. In the Step 3 finding template the field appears as:

```markdown
**Gap:** [Missing term | Weaker than standard | Weaker than fallback | Non-standard structure | Unacceptable]
```

The gap type is separate from the legal-risk and business-friction ratings that follow it in the same finding.